`deploy-managed-agent.sh` is the script that deploys the Earnings Reviewer managed-agent template from Anthropic's `anthropics/financial-services` repository. Three environment variables are exported first: `ANTHROPIC_API_KEY`, `FACTSET_MCP_URL` and `DALOOPA_MCP_URL`. The script is then run from the template's directory, `managed-agent-cookbooks/earnings-reviewer`, with the slug `earnings-reviewer` as its argument. The dots below are placeholders for real values.

```bash
export ANTHROPIC_API_KEY=sk-ant-...
export FACTSET_MCP_URL=... DALOOPA_MCP_URL=...
../../scripts/deploy-managed-agent.sh earnings-reviewer
```